`.claude/skills/steward/SKILL.md` is the file that sets how PR Steward behaves for everyone in a GitHub repository. PR Steward is the Claude agent that works on pull requests in repositories where it's on: it pushes commits to address review feedback, and it attempts to fix failing checks and resolve merge conflicts. Save the file at that exact path, then merge it to the repository's default branch. The file is the repository-wide counterpart to the **Instructions for Steward** setting on claude.ai, which covers the pull requests that one person opens.